**Q: What does it mean when all the strong models score nearly perfectly on my eval, or when they all score nearly zero?**

The "difficulty headroom" check in the eval-audit-and-sweep audit checklist, from Anthropic's "Picking the Right Model" workshop, reads both cases from the score spread. If every strong model already scores about 95%+, the eval cannot discriminate at the top. A sweep, meaning a run of the eval across models and inference parameters, will then differentiate mainly on cost. The checklist calls that still useful, but worth saying in advance. If every model scores about 0%, the eval reveals nothing about relative capability, and more often than not it has a task or grader bug.